Someone who advertises in ChatGPT and wants to handle that work inside Claude can look to the Claude marketplace for a plugin built for the job. Ads in ChatGPT go by the name OpenAI Ads, and the plugin covers three kinds of work on them: creating them, managing them and reporting on them. Its name in the marketplace is OpenAI Ads by Markifact.